Search Strategy is one of three skills in Anthropic's Enterprise Search plugin, and it is responsible for query decomposition and source-specific translation. It takes a question written in natural language and breaks it into targeted searches per source, where a source is a connected tool such as chat or email. The skill also handles ambiguity and falls back gracefully when sources are unavailable.